A developer writing alert rules for a university's transcript pipeline wants one alert for brief outages and another for encryption key trouble. She tries to find wording in the error that names the key, then tries watching for `not_captured`. Neither rule ever fires.

The Claude Compliance API gives no separate message for this case. On the messages endpoint for local sessions (sessions run on users' machines), the 503 "Captured content is temporarily unavailable. Try again shortly." reads identically whether the cause is a passing fault or a customer-managed encryption key that cannot be used. The API also never reports an unusable key as `not_captured`. Repetition is the only clue. Her rule should track these 503s per organization and raise the key alert when the error keeps recurring for an organization that uses a customer-managed key.